**Code review: a first `marketplace.json` for Claude Code**

A teammate submitted this file to define a Claude Code plugin marketplace. The `deploy` plugin's own manifest, `plugin.json`, already sets `version`.

```json
{
  "name": "_team..plugins",
  "owner": { "name": "Dana" },
  "metadata": { "version": "0.1.0" },
  "plugins": [
    {
      "name": "deploy",
      "source": "./plugins/deploy",
      "version": "2.0.0",
      "engines": { "claude-code": ">=2.1.400" }
    }
  ]
}
```

**Blocking: the marketplace name.** It opens with an underscore and contains `..`. A name must start with a letter or digit, use only letters, digits, `.`, `_`, and `-`, have no `..`, and avoid the reserved names. `claude plugin validate` fails this one because Claude Code can't install plugins from it. With `team-plugins`, the plugin id becomes `deploy@team-plugins`.

**Check first: `engines`.** The shape is right: a semver range under the `claude-code` key, declaring the Claude Code versions the plugin works on. The field requires v2.1.323 or later. If anyone still runs v2.0.15 through v2.1.75, remove it from every entry, since those versions reject the entire `marketplace.json` when any entry carries it.

**Warning: duplicate `version`.** `plugin.json` takes precedence over the entry's `2.0.0`, and validation warns about the pair.

**Warning: no marketplace description.** It is optional, but users see it and validation warns without it. Add `description` at the top level or `metadata.description`.

**Fine as written.** `metadata.version` is an accepted alternate for top-level `version`, the marketplace manifest version.

**Optional.** A `$schema` URL gives editor autocomplete and is ignored at load time. Setting `metadata.pluginRoot` provides a directory under which bare plugin source names resolve.